**thinking_tokens trending down over a session: bug?**

*Plotted `thinking_tokens` per turn for our Claude tutoring bot. The line slopes downward as chats get longer. Settings never changed.*

That pattern is expected. Adaptive thinking has Claude decide on every request how much to reason, and the amount per request tends to fall as a conversation grows. When a hard turn arrives late, such as a tricky proof near the end of a tutoring session, steer that turn from the prompt by ending the user message with:

```text
Please think hard before responding.
```

Because the line goes in the newest user message, the cached prompt stays as it is. A line in the system prompt, by contrast, would apply to every turn, including the routine ones.